A property management company runs everything on AWS. Finance wants a single cloud bill, and the operations team grants all permissions through AWS roles. A developer there wants to build an agent that triages maintenance requests and hopes to avoid a separate vendor invoice and a second permission system.

Claude Managed Agents on Amazon Bedrock matches this setup. It launched in beta on December 1, 2026. On Bedrock, AWS is the operator of the service, and AWS is also the party that bills for usage. Access is governed by AWS IAM (Identity and Access Management).

For the developer, this means that the question of who may use the agent service goes to whoever administers IAM, and the charges come from AWS. The team should keep in mind that the offering is a beta.